**Q: I thought Anthropic's staff would keep reviewing our traffic after we enable Enterprise Frontier Safeguards, with our bucket just holding copies. Is that how it works on Claude Models on Google Cloud (Anthropic managed)?**

No, the review duty shifts to you. Anthropic Human Review, in which a small, specialized Anthropic team reviews prompts and responses, is always off under Enterprise Frontier Safeguards (EFS, in beta). The Claude Console switches it off for the workspace when you save or create that workspace with your bucket. After the change takes effect, that team stops reviewing the workspace's new prompts and responses. Your own team then reviews Safety Cases, so line up reviewers as part of planning the setup.